Two hours into a refactoring conversation, a backend developer decides to try a different model for the remaining work and wonders whether changing now has a downside.

It does, and Claude Code tells him so. Since version 2.1.108, `/model` warns before switching models mid-conversation. The reason is prompt caching: after the switch, the next response re-reads the full history uncached. In a conversation as long as his, that is the whole two hours of history, and the warning lets him weigh this before he goes ahead.

Claude Code 2.1.108 added a second caching notice as well. If prompt caching is disabled through any of the `DISABLE_PROMPT_CACHING*` environment variables, a warning appears at startup. Should he have one of those variables left over in his environment, he learns about it when Claude Code launches.